**If a scheduled run gets rate limited, will my deployment stop until I switch it back on?**

It won't. In Claude Managed Agents (beta), recoverable failures, rate limits among them, don't pause a scheduled deployment. An automatic pause happens when a scheduled run fails with an unrecoverable error, such as an archived subagent or an archived environment. The `deployment.paused` webhook reports that, and it also fires when someone pauses the deployment by request. When the deployment is unpaused and resumes its schedule, you get `deployment.unpaused`. Related events are `deployment.created` for a new scheduled deployment and `deployment.updated` for changed properties, for example an edited schedule.